A meditation app for iPhone and Mac has been replaced by a successor, and its owner wants old copies to stop using Claude on his bill. The app has no API key to delete, because it calls the Claude API with App Attest tokens issued to each device.

The control is the app integration, the app's registration in the Claude Console. To stop a retired or compromised app:

1. Open the App integrations page at `platform.claude.com/keys/app-integrations`.
2. Find the integration in the list.
3. At the end of its row, open the **More actions** menu (three dots), select **Revoke**, then confirm.

Outstanding tokens are revoked, and devices can no longer request new ones. Revocation is permanent and covers every bundle ID in the integration, so the owner first checks that the successor's bundle ID isn't registered in the same one.